The close-month skill in Anthropic's small-business plugin treats saving and sending the close packet differently. Saving the packet to the owner's own drive is automatic. Sending it to an accountant or anyone else is not: Claude is told to draft the message, show it, and wait. The skill's list of things not to do repeats the point: "Do not send the packet to an accountant without approval."